**Q: Total beginner with Modal here. What do I have to set up before I can deploy the research agent from Anthropic's claude-cookbooks repo?**

There are three steps, which the cookbook's Modal hosting guide lists as prerequisites:

```bash
pip install modal
modal setup            # opens a browser to authenticate
modal secret create anthropic ANTHROPIC_API_KEY="$ANTHROPIC_API_KEY"
```

The first command installs the `modal` package. The second, `modal setup`, opens a browser so that you can authenticate. The third stores your Anthropic API key in a Modal secret named `anthropic`, under the key `ANTHROPIC_API_KEY`. That last command reads the value from the `ANTHROPIC_API_KEY` variable in your shell. The research agent's container image lists `ANTHROPIC_API_KEY` as a required environment variable.